# Questions and answers: file boundaries when an app hosts Claude Code

A host is a program that runs Claude Code for its users, such as an IDE or an app built on the Agent SDK.

**How do I stop Claude from reading beyond the working directories?**
Set `permissions.blockReadsOutsideWorkingDirectories`. The file tools then refuse such reads, whichever permission mode is active. Any settings file can hold it: user, project, local, or the managed settings an organization deploys.

**My app needs one folder to stay readable despite that block. What then?**
Name the folder or file in `permissions.blockReadsExemptPaths`. As a host-only key, it has exactly three routes in: the `--settings` flag, the Agent SDK's `settings` option, and the SDK's `applyFlagSettings()` method.

**Is there a matching block for writes?**
Yes. `permissions.blockWritesOutsideWorkingDirectories` makes `Write`, `Edit`, and `NotebookEdit` refuse paths outside the working directories in every permission mode. Some of Claude Code's own files are excepted. This key is also valid in any settings file.

**What if I want more access, not less?**
`permissions.additionalDirectories` gives Claude file access to directories outside the current one. It works from `~/.claude/settings.json`, `.claude/settings.json`, `.claude/settings.local.json`, or managed settings.

**Can an organization's settings affect the restrictions my host passes?**
They can. Where managed settings are deployed, `parentSettingsBehavior` either applies or drops the restrictions that an SDK or IDE host passes. Only managed settings may contain it, so the choice lies with the organization.

**The organization has several managed sources. Are they combined?**
That depends on `managedSourcesBehavior`, another managed-only key. It composes every deployed managed source instead of using just the one with the highest priority.